Ten tools appear in the Claude marketplace listing for one data integration. Two of them start with `list_`, namely `list_documents` and `list_resources`. Four have single-word names: `describe`, `query`, `search`, and `screenshot`. The remaining four are `begin_session`, `read_resource`, `call_agent`, and `build_workbook`. Together, these ten make up the toolset of the Sigma connector, which gives Claude users access to their data in Sigma.